# Mock interview: explaining Claude Tag scopes

*The topic is the Claude Tag API, a beta that only Claude Enterprise organizations can use.*

**Interviewer:** Where can a Claude Tag setting be stored?

**Candidate:** At three levels, each called a Claude Tag scope. Nearest is the Slack channel, then its workspace, then the organization's Slack defaults. A code channel, or a channel shared across an Enterprise Grid, can have one level more.

**Interviewer:** Could your script write to all three?

**Candidate:** Only to the first two. The Slack defaults have no API write. An organization owner changes them in claude.ai, mostly on the **Slack** page at claude.ai/admin-settings/claude-tag/channels/slack.

**Interviewer:** Nobody has set `enabled` at any level. Is Claude on?

**Candidate:** Yes. `enabled` is a boolean, labeled **Enable Claude Tag in this channel** in claude.ai and spelled `Enabled` in C# and Go. The nearest level with a value decides, and the result is `true` when all three are unset.

**Interviewer:** The design workspace stores `enabled: false` and the model line `opus`. Its `#launch` channel stores only `enabled: true`. What applies there?

**Candidate:** Claude is on, and the model is still `opus`. Inheritance is worked out one setting at a time, so overriding `enabled` doesn't detach the channel from the workspace's `model`, `environment_id` or `guest_policy`. Each of those looks for its own nearest value.

**Interviewer:** A Slack guest joins `#launch`. Which setting matters?

**Candidate:** `guest_policy`, the object behind **How should Claude work in channels with guests**. It controls what Claude does while a guest is in the channel. The channel stores none, so I check the workspace and then the Slack defaults. If neither sets one, `{"type": "restrict"}` applies.